**`package.json` for a manually set up MCP App**

The `package.json` of a hand-built MCP App (an interactive UI on the Model Context Protocol, written in TypeScript) carries one module setting and two scripts. `"type": "module"` enables ES module syntax. The `build` script runs `vite build`, and the `serve` script starts `server.ts` through `tsx`, which executes TypeScript.

```json
{
  "type": "module",
  "scripts": {
    "build": "vite build",
    "serve": "npx tsx server.ts"
  }
}
```